**Do I need to revert anything on my agent after experimenting with `agent_with_overrides`?**

There is nothing to undo. In Claude Managed Agents (beta), `agent_with_overrides` is a form of the `agent` parameter used at session creation, and its changes reach only the session that the request creates. The agent resource keeps its stored configuration, and its version history gains no new entry.

For example, if you start one session with a different model and a cleared system prompt, other sessions referencing that agent carry on unaffected. A later session created with the plain agent ID string uses the agent's latest version as it was before your experiment. To get the same overrides in another session, pass them again in that session's create request.